Kenji builds a chatbot for a bike-rental business that answers questions by having Claude write SQL. His prompt lists table names, column names and types. It occurs to him that a line like `location (TEXT)` says nothing about what the stored values look like.

The Claude Cookbook guide "Text to SQL with Claude" (September 23, 2024) names a prompting technique that may be worth exploring here: include a few rows of real data in the prompt itself, in addition to the database schema. With the guide's sample `departments` table, those rows would be:

```
id  name         location
1   HR           New York
2   Engineering  San Francisco
```

Sample rows may give Claude more context about the data's structure and content. The rows supplement the schema and do not replace it. The guide presents this as an option to try rather than a guaranteed gain, so Kenji tests it on his own questions.